**We deploy the Claude Enterprise MCP tunnel with the Helm chart and have its egress policy on. Does the authorization server need an entry there, even though it isn't an MCP server?**

It does. When the egress policy is on, add the authorization server to `networkPolicy.egress.mcpServers`. This is a top-level value in the chart, separate from the proxy settings under `gateway.config`.

Check whether the list is empty before you edit it. A default rule allows all pods in the release's namespace, and the first entry in the list ends that rule. If the authorization server would be your first entry, add your other servers at the same time so they remain allowed.